**Q: Any sanity check in `/litigation-legal:customize` if my edit contradicts another setting?**

There is one. The customize skill of the litigation-legal plugin, in Anthropic's claude-for-legal repository, tells Claude to flag the tension when a change would make your practice profile internally inconsistent. It names two examples. One is a plaintiff-only side paired with a defense-only roster of outside counsel. The other is a portfolio described as "high volume" with no matter workspaces configured. The guardrail is titled "Flag internal inconsistency", and the instruction in such cases is to flag the conflict to you.